**Piloting Inference hooks with a small group**

*I'm new to this and nervous about switching on our AI security server for the whole company. Can I start with a handful of people, myself included? I'm the Owner.*

A pilot group is supported in Claude Enterprise. On the Inference hooks settings page, turn on **Limit by role**, set **Inspect** to **Only selected roles**, and choose the roles in the dialog box that opens.

After that, a member is inspected only when two things are true: they are set to **Custom roles**, and they are assigned one of the selected roles. You won't be in the pilot. Members set to **User**, **Owner**, **Primary owner**, or any other role are passed over even when they hold a selected role, so test with a member who is set to **Custom roles**.